**Questions About Refusing Tool Calls in `BetaToolRunner` (Anthropic Go SDK)**

`BetaToolRunner` is a beta feature of the Anthropic Go SDK, used through the `toolrunner` package. It automates the Claude API's tool use loop. Each tool has a handler, which is the Go function that runs when Claude calls that tool.

*Can my loop look at a call Claude requested and skip it?*

No. The Go runner always runs the requested tools, and it appends the assistant message and the tool results itself. The code around the runner has no point at which it can veto a call.

*What if I edit `runner.Params` once I see a call I dislike?*

That doesn't stop the call. A change to `runner.Params` affects only later requests, so a call Claude has already made goes ahead regardless.

*Then how is a call refused?*

The handler refuses it. Check for approval at the start of the handler and return an error before any work begins:

```go
if !approved(input.To) {
    return anthropic.BetaToolResultBlockParamContentUnion{}, fmt.Errorf("denied by the user: %s", input.To)
}
```

Here `approved` is your own function and `input.To` is the recipient field of an email tool's input. Because the handlers for one turn run concurrently, the check must be safe to call in parallel.

*What does Claude receive after a refusal?*

The returned error goes back to Claude as a `tool_result`, the block that reports a tool's outcome, with `is_error: true`. The code after the check never executes, so no email is sent.

*Do refusals make an iteration limit unnecessary?*

They do not. A denial blocks one call's work, while `MaxIterations` bounds the loop as a whole. Keep it set whether or not your handlers deny calls.